Mei is a freelance developer about to hand over a client's new website. She still has to set up a check on the site, and she wonders whether Claude is limited to reading her monitoring data or has tools for adding new items as well.

The tool list for the Better Stack plugin for Claude answers that, because many of its entries begin with `create_`. Five of them are:

- `create_monitor`
- `create_heartbeat`
- `create_metric_expression`
- `create_error_issue`
- `create_release`

Their names refer to a monitor, a heartbeat, a metric expression, an error issue and a release. For Mei's website check, the name that fits is `create_monitor`, and the plugin's marketplace listing says the agent can manage uptime monitors in natural language. She adds the plugin to Claude, which connects it to her Better Stack Uptime and Telemetry data, and describes what she needs in plain words.